**The Raw data tab in report-builder workbooks**

Raw data is the last tab of the XLSX workbook that the report-builder skill, part of Anthropic's small-business plugin, has Claude attach to a report. It follows the Summary tab and the tabs for each metric group. The skill's output template specifies that it holds everything pulled for the report, unmodified, so that the business owner or their accountant can check the math.